**I lowered effort to save money, and now long jobs end with "want me to continue?" Related?**

It can be. On long, multistep tasks, Claude Fable 5.2 sometimes ends its turn while work remains. You'll see it in three forms: the model lists what is left to do, it offers to continue, or it stops at an ordinary obstacle. This occurs more often at `low` and `medium`, the two lowest settings of the effort parameter that controls thinking depth. The behavior shows up without any code change, so check for it when you carry prompts over to Claude Fable 5.2. The end of a turn isn't proof that the task is finished.